**Getting a plugin marketplace validation report in Rust**

A `PluginMarketplaceValidationReport` can be obtained in two ways with Anthropic's Rust SDK. For an archive, the request is `POST /v1/organizations/plugin_marketplaces/validate_archive`, and for a repository it is `POST /v1/organizations/plugin_marketplaces/validate_repository`. The matching methods on `client.organization().plugin_marketplaces()` carry the endpoint names: `validate_archive` takes `PluginMarketplaceValidateArchiveParams`, and `validate_repository` takes `PluginMarketplaceValidateRepositoryParams`.

```rust
// params: PluginMarketplaceValidateRepositoryParams
client.organization().plugin_marketplaces().validate_repository(params).await
```